`outputConfig()` on the `MessageCreateParams` builder takes a Java class in the Claude Java SDK and turns the request into a structured outputs request, in which Claude's response follows a schema. With a class passed in, the builder produces a `StructuredMessageCreateParams<T>`. Sending those params through `client.messages().create(params)` yields a `StructuredMessage<T>`.

```java
static class ContactInfo {
    public String name;
    public String email;
}

StructuredMessageCreateParams<ContactInfo> params = MessageCreateParams.builder()
    .model(Model.CLAUDE_OPUS_5_6)
    .maxTokens(1024)
    .addUserMessage("Extract: John Smith (john@example.com)")
    .outputConfig(ContactInfo.class)
    .build();

StructuredMessage<ContactInfo> response = client.messages().create(params);
```